A product manager at a small software shop keeps a homemade spreadsheet of which Claude capabilities are still pre-release, filling it in from memory and from labels he happens to spot. He knows it has gaps.

The Claude Help Center already keeps such a list. Its article "Available beta and research preview features" contains a table of the features currently offered in beta or research preview across Anthropic's products. Each row gives three things: the feature's name, its category, and its status. Clicking a feature's name opens more information about it. He can use that table in place of his spreadsheet, and because availability varies by plan, he should open each linked article to confirm which plans support the feature.